The Amazon CloudWatch Observability add-on, installed with container log capture enabled, is one of two ways to get Claude apps gateway's logs into CloudWatch when the gateway runs on Amazon EKS. A Fluent Bit DaemonSet is the other. The gateway, which sits between Claude Code and Amazon Bedrock, emits audit events and operational logs on stderr, and EKS doesn't send pod logs to CloudWatch by default. Until one of the two is installed, the gateway's audit trail is lost.